Application Default Credentials (ADC) are the recommended way to authenticate `AnthropicGoogleCloud`, the Anthropic Python SDK client for Claude Models on Google Cloud (Anthropic managed). The client discovers them by calling `google.auth.default()`. Loading is lazy: it happens on the first request, and the result is cached for the life of the client. ADC covers `gcloud auth application-default login`, the `GOOGLE_APPLICATION_CREDENTIALS` variable, workload identity on GKE or Cloud Run, and the metadata server on GCE or Cloud Functions.